**Worked Example: An Interview Becomes a Captioned Vertical Video**

Suppose a user has recorded an interview and wants a 9:16 version with captions. Picsart Media Studio, a plugin in the Claude marketplace for creating, editing and rendering videos and images in Claude, takes requests in plain language. Three example prompts from its listing fit this job, and they are arranged here as one possible sequence.

**Step 1: Change the frame.** The prompt for reframing reads:

> "Reframe this video to 9:16, following the speaker instead of center-cropping."

This request names both the target aspect ratio and the method. The frame is to follow the person speaking and not simply keep the middle of the picture.

**Step 2: Caption the speech.** For captions, the listing offers:

> "Transcribe this interview and add captions that highlight each word as it's spoken."

Two tasks are combined here, the transcription of the interview and the addition of captions with word-by-word highlighting.

**Step 3: Check and render.** The preview-and-export example is:

> "Show me a few frames, then render it as an MP4 and a GIF."

The user sees a few frames first, and the render follows in two formats.

**Step 4: Revise or keep.** Picsart Media Studio returns every result as an editable scene, which the user can refine and render again. If the first MP4 and GIF need changes, the scene is still there to work on. The result can also be saved to the user's Picsart Drive.